# Worked example: mobile access for three people only

An admin on a Claude Enterprise plan wants three field engineers to use Claude on their phones while everyone else is blocked. Role-based mobile restrictions exist only on Enterprise plans.

Blocking the whole organization and exempting the three engineers through a role would fail. When the organization's Mobile app restriction setting and a user's custom roles differ, the most restrictive option wins. A role can tighten the organization's restriction but never loosen it, and a single restricting role blocks a person.

The admin works in the other direction:

1. She leaves the organization at No restriction.
2. In Organization settings > Roles, she creates a custom role and selects Block all mobile apps on its Restrictions tab.
3. Before clicking "Save," she turns off anything these people shouldn't have. A new role begins with all the capabilities, connectors, and models the organization allows, and access adds up across custom roles.
4. She assigns the role to a group and adds everyone except the three engineers.
5. On the Members page, she sets each group member's role to Custom, so each has only the access their custom roles give.

One weak point remains. Anyone who can manage roles can remove the role's restriction, even when it applies to them. Such changes are recorded: the audit logs show `org_role_permission_added` or `org_role_permission_removed`, and the Compliance API shows `rbac_role_permission_added` or `rbac_role_permission_removed`. Because she chose Block all mobile apps, the action field shows both `taint_public_mobile_apps_blocked` and `taint_managed_mobile_apps_blocked`. Block unmanaged apps would appear as `taint_public_mobile_apps_blocked`.